Gabriel, a financial analyst at a travel company, needs two line charts for a quarterly review: Claude consumption over time and Claude spending over time. He was about to write Python code to group records by period himself.

Two beta analytics resources in the Anthropic Python SDK return time-bucket items, as their type names show. They are `usage_report` and `cost_report`:

```python
usage = client.beta.organization.analytics.usage_report.list(**params)
cost = client.beta.organization.analytics.cost_report.list(**params)
```

In these calls `client` is the SDK client and `params` holds the request parameters. `usage_report.list` sends GET /v1/organizations/analytics/usage_report, and its return type is `SyncReportPageCursor[BetaAnalyticsUsageReportTimeBucket]`. `cost_report.list` sends GET /v1/organizations/analytics/cost_report, and its return type is `SyncReportPageCursor[BetaAnalyticsCostReportTimeBucket]`. `SyncReportPageCursor` is the page object, and the bracketed name is the type of item inside it. Gabriel feeds the first result to his consumption chart and the second to his spending chart.